Midway through an AI workshop, a veteran math teacher raised her hand and asked the presenter, Sunita, who had come up with the ideas behind the session. Sunita knew the materials came from Claude Academy but wanted to credit the underlying thinking accurately.

The AI Fluency for pK-12 Train the Trainer course is based on the AI Fluency Framework, which two professors developed. They are Prof. Rick Dakan of Ringling College of Art and Design and Prof. Joseph Feller of University College Cork. Sunita can tell her colleague that the framework comes from Dakan and Feller, and that the course materials built on it are copyright 2026 Anthropic and the American Federation of Teachers.